Sealed Safety Data stands apart from the other Enterprise Frontier Safeguards (EFS, in beta) data categories by listing model reasoning among its contents, next to prompts and responses, encrypted in Anthropic's format. A Transcript is defined as a readable copy of a prompt and response. Safety Correspondence covers Safety Cases, Safety Notices, and Safety Case Responses. Neither of those two definitions includes model reasoning.